A woman opening a small bakery has settled on a name and three colours she likes, but she has nothing to put on the shop sign or the paper bags. She wants a simple emblem and the bakery's name set in matching lettering.

Logo Generator, a plugin listed in the Claude marketplace, is built for this job. Its listing describes it as a "brand mark studio." It takes two things from the user, a brand name and a palette, and draws a vector symbol and a wordmark, which is the name itself rendered as a design. The results are saved in the user's MegaScenes library.

The baker would add the plugin with the "Add to Claude" button on its marketplace page, then supply her bakery's name and her chosen colours.